**Getting Claude into a new personal Slack channel**

A personal workspace with Claude Tag, Claude's presence in Slack, begins as an ordinary new Slack channel. Public is the recommended setting because it lets teammates discover what you're doing and join in; go private only when the work requires it. Under either setting the channel keeps its own memory, meaning what Claude learns there for later threads to build on. Once the channel exists, the command that brings Claude in is `/invite @Claude`.